Priya maintains a travel company's assistant, in which a router passes each request to one of several specialist helpers. She wants the main agent to take over the baggage helper's job and needs to know what happens to each part of it.

Anthropic's single-agent-loop-kit repository covers this in step 3 of its skill, `skill/steps/03-fold.md`, which applies to any subagent whose verdict is `fold`. A fold splits the subagent three ways. Its knowledge becomes a skill, a set of instructions the main agent loads when needed. Its API calls become tools that the main agent calls directly. Its route, the path the router used to send it work, goes away.

The step folds one subagent at a time. If Priya has also marked the seat-change helper `fold`, she finishes the baggage fold first and handles the second as a separate change.